A junior front-end developer has been told to build a "test your setup" page for a recruiting firm's remote interviews, and she does not know what order the checks belong in. The probe-sdk skill in the partner-built Zoom plugin for Claude, in Anthropic's knowledge-work-plugins repository, describes a common six-step lifecycle for the Zoom Probe SDK, Zoom's SDK for client-side diagnostics:

1. Initialize `Prober` / `Reporter`.
2. Request media permissions and enumerate devices.
3. Run targeted diagnostics (`diagnoseAudio`, `diagnoseVideo`).
4. Run the comprehensive network diagnostic (`startToDiagnose`) and stream stats to the UI.
5. Produce the final report and apply readiness gates.
6. Stop and clean up (`stopToDiagnose`, `stopToDiagnoseVideo`, `releaseMediaStream`, `cleanup`).

Following this pattern, her page asks for permissions and lists devices first, tests audio and video next, then tests the network, and only afterward judges whether the candidate is ready.